A translation bureau's developer swapped credentials last week. The earlier one worked in a single workspace, and the replacement was made to cover the whole organization so that one subtitle tool could serve several workspaces. Her request code is unchanged, and nothing in it says which workspace a call is for.

The missing piece is the `anthropic-workspace-id` header, which names the workspace for a Claude API request. A Developer API key, the secret that code uses to call Claude, gets a **Scope** when it is created in the Claude Console. Once that **Scope** is **Organization**, naming a workspace is mandatory on each Claude API request. The subtitle tool therefore has to send `anthropic-workspace-id` with every call, identifying whichever workspace that job belongs to.